**`left_click` in the Claude browser toolset: coordinates only?**

No, it works two ways. The `left_click` tool in the Claude Messages API's browser toolset, whose input type is `BrowserLeftClickInput`, performs a left-click either at a viewport coordinate or on an element identified by reference. A coordinate is a pixel position in the browser viewport. An element reference is a string such as "ref_7" returned by an earlier `read_page` or `find` result; references are scoped to the tab that produced them and become stale after navigation or a major re-render. This differs from `left_click_drag`, which requires coordinate targets for both of its endpoints.